**Q: Where do the Claude trace spans actually originate?**

There are two origins in Anthropic's OpenTelemetry export, a beta feature for tracing Messages API requests and Claude Managed Agents sessions. The first is the Claude SDK, which emits spans (the units of work in a trace) in Python, TypeScript, C#, Go, Java, PHP, and Ruby. The second is the API itself, whose spans you receive by adding an OpenTelemetry destination in the Claude Console. The export sends traces to any platform that accepts OTLP, the OpenTelemetry protocol.